**`upstream request failed` (HTTP 502) in Claude Tag**

`upstream request failed` is the reason attached to an HTTP 502 when Claude, using Claude Tag's federated agent access, gets no answer from the gateway or API it called. Either Claude couldn't connect to the host, or the connection closed or timed out before a valid response arrived. The request might still have reached the service. If it changes data, check your logs before you ask Claude to retry.